An IT administrator supports 300 laptops and keeps a spreadsheet of the automated checks each team has wired into Claude Code. It depends on people emailing him their settings, and it is always out of date.

Those checks are hooks, and Claude Code's OpenTelemetry export lists them itself. At session start it logs one `claude_code.hook_registered` event per configured hook, and this is the event meant for taking inventory of which hooks are active across a fleet. It complements `hook_execution_start` and `hook_execution_complete`, which are per-execution events and describe hooks as they run. For the question of what is configured, he should collect `claude_code.hook_registered`; for what actually ran and how it went, the two execution events apply. With `CLAUDE_CODE_ENABLE_TELEMETRY=1` and a logs exporter such as `OTEL_LOGS_EXPORTER=otlp`, the backend replaces his spreadsheet.